**Agent loop handling on Claude Fable 5.1**

*Long-time API dev here. My agent loop replays thinking blocks and issues lots of tool calls on Claude Fable 5. Does Claude Fable 5.1 touch any of that, or only writing style?*

Both areas are affected. "Prompting Claude Fable 5.1", which also applies to Claude Mythos 5.1, lists eight differences from Claude Fable 5. Those closest to your loop are passing thinking blocks back unchanged, tool-call batching in agent loops, finishing long tasks, and user-facing progress updates. Two involve effort: effort levels, and search triggering at low effort. The remaining two, formatting and writing density, concern the written output. Work through that guide first, and then apply the general prompting techniques for current Claude models.